**Reaching a directory outside the working directory**

Sometimes Claude needs files that live outside the main working directory of a Claude Code session, such as a shared configuration folder. You can grant that access at launch, but the default behavior leaves the extra folder's CLAUDE.md files, the markdown files holding persistent instructions for Claude, unloaded. The option that opens up such extra directories is the `--add-dir` flag, used as in `claude --add-dir ../shared-config`.